`GET /v1/deployment_runs?deployment_id=...` is ListDeploymentRuns in Claude Managed Agents (beta). It lists the records of trigger attempts for one scheduled deployment, and adding `has_error=true` filters the list to failures:

```
GET /v1/deployment_runs?deployment_id=...&has_error=true
anthropic-beta: managed-agents-2026-04-01
```

Results are paginated. Each failed record has an `error.type`; examples include `vault_not_found_error`, `session_rate_limited_error`, `environment_archived_error` and `agent_archived_error`.